An IT administrator named Devraj keeps an inventory of every integration his colleagues use with Claude. A teammate has asked for the one that reads Anthropic's learning material, and Devraj needs to record what kind of service it is, where it lives, and what it can do.

The integration is the Claude Academy connector. Technically it is a Model Context Protocol (MCP) server, hosted at `https://academy.claude.com/mcp`. It exposes exactly four tools, all of them read-only:

- `search_academy` runs keyword searches.
- `get_content` reads one item.
- `list_content` lists what is published.
- `show_content` displays one item, as an interactive card in apps that support it.

None of the four writes or changes anything, so Devraj can enter it as a read-only MCP server for Claude Academy, Anthropic's free learning site for Claude.